Lena has written a library that decides how an agent plans, what it remembers, and which model it picks for each step. She would like the Model Context Protocol (MCP) community to adopt her library's design as the standard way to build agents, and she plans to pitch it to the MCP Agents Interest Group.

That pitch falls outside the group's charter. Building or standardizing general-purpose agent frameworks and runtimes is out of scope, and so are internal choices about planning, memory, model selection, and orchestration. The Agents Interest Group focuses on behavior at MCP interoperability boundaries rather than on host or server implementation internals. Lena can reframe her contribution around what crosses that boundary. How an MCP client discovers her agent's capabilities or delegates work to it concerns interoperability, while her planner's inner logic remains her own implementation choice.